Tseha, a product in the Claude marketplace that delivers an organization's development standards to Claude, provides package definitions. A package definition states which component packages are assigned to a project. According to Tseha's listing, the purpose of supplying these definitions is "so imports always come from approved sources."